**Limited access** is the network access level that a new Claude Tag environment starts with. An environment is the sandboxed compute configuration a Slack channel's sessions run in. At this level, the environment allows a documented set of package registries and developer hosts. A channel can therefore reach hosts such as `pypi.org` and `registry.npmjs.org` without an admin adding any domain entry for them.